The office printer at a small architecture studio has run dry, and Priya, the office manager, would like to hand off the reorder while still seeing the price before any money moves.

With Link, Stripe's digital wallet, connected in Claude Duet, the work splits between the assistant and Priya. She asks Claude Duet for ink for the office printer. Claude Duet finds the item and asks her to approve the purchase. She then approves the amount in Link itself, in either of two places: the Link mobile app or app.link.com. Claude Duet pays once that approval is given, so Priya sees the amount first.

The Claude changelog described this flow on October 21, 2026, as a beta feature available on Pro, Max, and Ultra plans in the US, with a US payment method.